An empty chat history in Claude for Excel, PowerPoint or Word after signing back in can come from a connection change, not a deletion. Conversations drop out of view when the new sign-in uses another gateway URL, Foundry resource, Google Cloud project or AWS account, or when IT has added or removed a gateway in front of Microsoft Foundry or Vertex AI. Signing in with the previous details brings them back, except for any of the oldest that the 50-per-app limit has since removed. Logging out of the add-in does not itself delete conversations in these three apps.